**Q: Who owns the MCP conformance tests? The SDK WG?**

No. The Model Context Protocol conformance test suite is owned by the Conformance Testing project, at github.com/modelcontextprotocol/conformance. Authoring conformance tests is out of scope for the MCP SDK Working Group.

The two are closely linked, because the tier assignments of official MCP SDKs depend on conformance scores. The SDK Working Group consumes the conformance results and works with the Conformance Testing project to ensure that each official SDK runs the suite and publishes its results. Information also flows the other way: when the working group finds gaps in test coverage, it feeds them back to the Conformance Testing project.